**Q: Hi all, first week with the Claude API here. Some of our requests are tied to user profiles, and my manager wants token counts per profile. Which analytics option does that, and what do the IDs look like?**

Call `GET /v1/organizations/analytics/usage` (Get Token Usage By Dimension, currently in beta) with `group_by[]=user_profile_id`. Each row's `group.user_profile_id` gives the user profile that the usage was attributed to, as a tagged ID with the `uprof_` prefix, for example `uprof_01M33NeYUQK2WV9PpYcsPHLi`.

The field is populated only when `user_profile_id` is among the `group_by[]` dimensions. In a grouped report, null means the usage named no profile. You'll need an API key with the `read:analytics` scope or an Admin API key. Organizations with HIPAA readiness enabled can't use the endpoint and receive a 400 error.